The owner of a dog-grooming salon plans a month of Instagram posts and two customer newsletters with Claude. The posts come back with designs, the newsletters arrive as words only, and she wonders whether something broke.

Nothing broke. The canva-creator skill in Anthropic's small-business plugin keeps emails text-only and forbids generating any Canva design for an email row of the content calendar. Even one design breaks the rule, and so do softer versions such as generating a template "just to give you a visual reference" or offering to preview an email template.

The skill's gotchas file gives two reasons. Canva's email-template autofill, which fills a template's fields through the API, produces placeholder graphics such as stock landscapes and blank rectangles in service-grid tiles. Variation thumbnails also fail to render in chat. Canva is therefore out of scope for the whole email path.